Upstream MCP servers, the servers that sit behind an MCP tunnel on Claude Platform (research preview), have two recommended hardening measures. Each one should require OAuth as the MCP authorization spec describes it, and each one should expose only the tools and data that its purpose requires. The tunnel already authenticates at the transport level, so OAuth acts as defense in depth on top of that. OAuth additionally makes user-level authorization possible at the data layer.